**Q: Easiest thing would be to forward the /vendor-ai-review report straight to the vendor so they see our concerns. Any problem with that?**

Yes, and the report warns against it. The output template of the `/vendor-ai-review` skill (ai-governance-legal plugin, Anthropic's claude-for-legal repository) opens with a work-product header that differs by the user's role, followed by a confidentiality notice. The notice says the review derives from vendor contract terms that are typically confidential under NDA, may itself be privileged, and inherits the confidentiality and privilege status of those terms. Distributing it beyond the privilege circle, for example by forwarding it to the vendor or sharing it in an open channel, can waive privilege and breach the NDA. It ends: "Mark, store, and route accordingly."